Picking a Claude model that can read a URL comes down to five families. Haiku offers `claude-haiku-4-5-20251001` and `claude-haiku-5-5`. Sonnet has `claude-sonnet-4-6`, `claude-sonnet-5`, `claude-sonnet-5-5` and `claude-sonnet-5-6`. Opus covers `claude-opus-4-5-20251101`, `claude-opus-4-6`, `claude-opus-4-7`, `claude-opus-4-8`, `claude-opus-5`, `claude-opus-5-5` and `claude-opus-5-6`. Mythos includes `claude-mythos-preview`, `claude-mythos-5`, `claude-mythos-5-1` and `claude-mythos-5-2`, and Fable includes `claude-fable-5`, `claude-fable-5-1` and `claude-fable-5-2`. All of them support the Claude Platform web fetch tool, though its dynamic filtering (code-based trimming of fetched content) needs Claude 4.6 or later or Claude Mythos Preview.